Seller Central sales and Amazon advertising results can be pulled into Claude through Supermetrics. For Sponsored Display, Sponsored Brands and Sponsored Products, the figures include spend, sales, advertising cost of sales (ACoS) and return on ad spend (ROAS), viewed per ASIN (Amazon's product identifier), search term, keyword or campaign. In the Supermetrics Ads & Marketing Analytics plugin, this reporting comes from the skill called `amazon-ads`.